A contractor named Priya has inherited a support tool that calls Zoom's co-browsing service, and she wants one trustworthy list of the calls available to her. She is wary of hand-typed documentation that drifts from the real API.

The file she needs is `cobrowse-sdk-api.md`, the Zoom Cobrowse SDK API reference in the rest-api skill of the partner-built Zoom plugin, found in Anthropic's knowledge-work-plugins GitHub repository. It describes itself as an "Authoritative endpoint inventory for Cobrowse SDK" and says that it mirrors the official Zoom API Hub OpenAPI document for that product area. Its methods and paths are generated from the `paths` object of that document. Priya can open it at `partner-built/zoom-plugin/skills/rest-api/references/cobrowse-sdk-api.md` and compare her tool's calls against its table.